The current Claude tokenizer, which determines how text is counted in tokens, was introduced with Claude Opus 4.7. Under it, 1M tokens holds roughly 555k words, or about 2.5M Unicode characters. Models that came before Opus 4.7 pack more words into the same count, fitting about 750k words in 1M tokens.